Converting a standard tool use request in the Claude Python SDK into one that yields no more than a single tool call takes one added argument. The model, `max_tokens`, tools and messages stay as they are. In this request to `claude-opus-5-6`, which may also reply in text without a tool, the addition is `tool_choice` with type `auto` and `disable_parallel_tool_use` set to `True`:

```python
client = Anthropic()

response = client.messages.create(
    model="claude-opus-5-6",
    max_tokens=1024,
    tools=[
        {
            "name": "get_weather",
            "description": "Get the current weather in a given location",
            "input_schema": {
                "type": "object",
                "properties": {
                    "location": {
                        "type": "string",
                        "description": "The city and state, e.g. San Francisco, CA",
                    }
                },
                "required": ["location"],
            },
        }
    ],
    tool_choice={"type": "auto", "disable_parallel_tool_use": True},
    messages=[
        {
            "role": "user",
            "content": "What is the weather in San Francisco and New York?",
        }
    ],
)
print(response.content)
```